**Saving a skill-generated file to disk in Python**

After a Claude Skill creates a document through the beta Claude API, three steps bring it to the local machine: find the file IDs in the response, save the files, and report the outcome. Each saved result has a `success` flag, an `output_path` and a `size`. The Claude Cookbook's Skills introduction (October 2025) handles these steps with `extract_file_ids`, `download_all_files` and `print_download_summary`, which it imports from its own module, `file_utils`. Here `pdf_response` is a Skills response, `client` is the `Anthropic` client and `OUTPUT_DIR` is the destination.

```python
from file_utils import download_all_files, extract_file_ids, print_download_summary

if extract_file_ids(pdf_response):
    results = download_all_files(
        client, pdf_response, output_dir=str(OUTPUT_DIR), prefix="receipt_"
    )
    print_download_summary(results)
    for result in results:
        if result["success"]:
            print(result["output_path"], result["size"])
```